Which API should customer requests go through if they need Enterprise Frontier Safeguards (EFS), the beta offering that keeps a customer's safety data in a bucket owned by the customer or by the company serving them? The answer is identical on Amazon Bedrock (bedrock-runtime), Claude Platform on AWS, both Claude Models on Google Cloud offerings (Anthropic managed and Google managed), and the Claude API. Each supports EFS for customer traffic through the Messages API, marked Beta, and no other API appears in any platform's listing.